**Q: I made our team's Claude project and started it as private. What can I control as the person who created it? Can I open it up later or take someone's access away?**

You can do both. Claude projects have three permission levels: "Can view", "Can edit" and project creator. The creator holds the highest level and controls everything, including who sees the project. As creator, you can share it with specific people or make your private project visible to the entire organization. You can also modify a member's permissions or remove their access as needed. Sharing with members of your organization requires a Claude for Work plan, meaning Team or Enterprise.